Planning day is approaching, and a tech lead on a mobile banking team spends hours collecting bug reports and chat comments before anyone can discuss priorities. He wants the collecting automated but the choosing left to people, along with a realistic finish date.

Command by Asana, a product for managing large engineering teams, divides the work that way. Anthropic's September 29, 2026 article on Asana describes the flow:

1. Agents populate the team's unplanned board with tickets pulled from customer feedback and from comments in the team's feedback channel in Slack.
2. People decide what moves from that board into the cycle.
3. Command predicts the cycle's time to completion with optimistic, balanced and conservative estimates.

A ticket can be assigned to a person or to a coding agent.